**Q: I believe I can change or clear the custom traces URL on an Anthropic telemetry destination without losing the registered headers. True? And where do traces go once it's cleared?**

A: True: changing `traces.endpoint_url` alone keeps the registered headers. That argument of `anthropic_beta_telemetry_destination`, in the Anthropic Terraform provider, holds the full URL for a collector that takes traces on a path other than `/v1/traces`.

On update, `null` removes the URL, and the API then posts traces to the destination's top-level `endpoint_url` with `/v1/traces` appended. On create, `null` is the same as leaving the argument out.